A hobbyist developer wrote a small plugin for his board game club, and its connectors disappeared after the app updated. The configuration in `.mcp.json` looked correct in his editor, so he reread it several times and found nothing wrong.

He should check whether the file starts with a byte-order mark, an invisible marker at the very beginning of a text file. Claude Desktop v18.35363.2 (2026-12-04) changed plugins to load no connectors from a file, such as `.mcp.json`, that starts with one. The place to look is the plugin's page in Claude Desktop, which names the affected file and says how to fix it.

One exception applies: in third-party deployments, plugins that the organization provisions are not subject to this rule. A personal plugin like his doesn't qualify for that exception.